**Q: Tool list for the Intralinks DealCentre AI MCP server?**

The Intralinks DealCentre AI MCP (Model Context Protocol) server, which connects Claude to a user's deals on Intralinks' DealCentre AI dealmaking platform, has ten tools in its Claude marketplace listing:

- `ask_deal_ai`
- `create_document_request`
- `get_all_deals`
- `get_data_room_index`
- `get_deal`
- `get_deal_activity`
- `get_deal_contents`
- `get_document_insights`
- `search_deal_contents`
- `submit_question`

Six of the ten names begin with `get_`, and the other four begin with `ask_`, `create_`, `search_` and `submit_`. According to the listing, these tools together let dealmakers query, monitor and drive an active M&A (mergers and acquisitions) data room from within Claude.